**The model-latency column in an eval**

The model-latency column in an eval of a Claude application should hold the time of the final successful request only. Four things stay out of it: client-side retries, backoff sleeps between attempts, local queueing behind a semaphore (a limiter on concurrent requests), and post-processing. Total wall-clock time can be recorded separately if it is useful. Without these boundaries, whichever variant hit more transient errors looks slower.